Ngozi maintains an assistant for a farm-equipment dealer. Its answers already quote short plain-text notes. Her other material comes in different forms: tractor manuals as PDFs, parts guides she uploaded earlier, and matches from the dealer's own search tool. She was planning to convert everything into plain strings just to keep getting quotes.

That conversion isn't needed. Citations in the Claude API, which return quotes and where they are located, work for PDFs and for files uploaded with the Files API as well as plain text. They also work in search result blocks, which carry the results of a search her app runs. For documents, she adds `"citations": {"enabled": True}` to each document block. One limit applies to the manuals: Claude can cite only text, so images inside a PDF and scanned PDFs with no text can't be cited.